Several Bluetooth devices stay distinguishable in the Claude desktop app's device picker when each adds a few bytes of its own Bluetooth MAC address to its advertised name. The name itself should begin with `Claude`, because that prefix is what lets the picker filter to the device. Both conventions apply to the name advertised over the Nordic UART Service, and they come from the Hardware Buddy BLE Protocol in the anthropics/claude-desktop-buddy repository.